**Which profile was I on before?**

*I juggle three `ant` profiles and always forget which was active before an `org:admin` login for the Admin API. How do people keep track?*

Run `ant profile list` before logging in. The active profile is marked with `*`, so note that name. When the admin work is done, drop the token and return to it:

```bash
ant profile list                 # before login; say "work" has the *
# ... admin session ...
unset ANTHROPIC_AUTH_TOKEN
ant profile activate work
```

Two cases change the last line. If no profile was marked, or if `admin` itself was the marked one, activate a different profile. If you unset `ANTHROPIC_BASE_URL` for the session, set it again afterward or close the shell.